Last spring a toy maker ran a second, experimental deployment to connect Claude to its parts catalog. The developer killed the credential used to set it up, yet the experiment's certificate still appears as trusted.

That is expected on a Claude Enterprise MCP tunnel, the encrypted path between Anthropic and a proxy in the company's network. Anthropic verifies the proxy against the tunnel's certificate authorities (CAs), and revoking the token that added a CA doesn't remove trust in that CA. It stays trusted until an Owner, meaning an Owner or Primary Owner of the organization, revokes the CA itself. The token and the CA need separate revocations. The developer should ask an Owner to work through the "Revoke an unused certificate" procedure, which first rules out an old CA that an install still serves.